**Q: So before MCP Apps came out, Claude couldn't connect to my work tools at all, right?**

No, it could. When Anthropic announced interactive connectors on January 26, 2026, it said that Claude already connected to users' tools and took actions on their behalf. What MCP Apps changed is how those tools appear. MCP Apps is an extension to the Model Context Protocol (MCP), and with it the tools show up as interactive connectors right in the conversation. Anthropic described the benefit this way: "you can see what's happening and collaborate in real time." The connection and the ability to act existed earlier, and the interface inside the chat was the new part.